The RTMS 5-Minute Preflight Runbook is a short checklist stored at `skills/rtms/RUNBOOK.md` inside the partner-built Zoom plugin, which lives under `partner-built/zoom-plugin` in the GitHub repository anthropics/knowledge-work-plugins. It is meant to be worked through before deep debugging begins. Its stated job is to catch the highest-frequency issues in Zoom RTMS, which the runbook describes as backend-first media ingestion, and to catch them fast. The surrounding plugin is a Claude plugin for planning, building and debugging Zoom integrations.